**Q: Should the dependency install for our web repo go in the Claude Tag environment's setup script?**

Put it in that repository's `CLAUDE.md` instead. In Claude Tag (Claude in Slack), setup that belongs to one repository, such as installing its dependencies, goes in the repository's own `CLAUDE.md` file and stays out of the environment. Claude reads the file when it starts work in that repository.

The reason is upkeep: the people who maintain the repository can keep those steps current as the project changes. The environment, a shared cloud configuration that an Owner creates and chooses for a channel, workspace, or organization, has a setup script meant for tools that must be installed before Claude starts, such as a language runtime or a database client.